**Deciding whether a token may run one step of a Zoom API chain**

To tell whether an access token can perform a given operation, a backend needs the token's scopes as a list and a test against what the operation requires. One missing scope is enough to count the operation as not permitted:

```javascript
const tokenInfo = await getTokenInfo(accessToken);
const tokenScopes = tokenInfo.scope.split(' ');

for (const op of operations) {
  const hasPermission = op.requiredScopes.every(
    scope => tokenScopes.includes(scope)
  );
  // ...
}
```

The space-separated `scope` string comes from `getTokenInfo`, and the check repeats for each operation in order. This is how `executeWithDegradation(operations, accessToken)` begins in the Zoom plugin's authorization-patterns reference, an example for developers' own applications.